**Q: I've rewritten my MCP server's form-filling tool as a skill. Now that the skill covers it, I can delete the tool and clean up, right?**

Keep the tool. Some Claude chats and some Claude Code setups can't load skills from MCP servers, but they can still get your server's tool list. Examples are chats without a supported model and most chats with **Auto** selected in the model picker.

When a tool does the same job as a skill, leave it in your `tools/list` result so that those clients can still do the task. Keep accepting calls to it as well, even when the request declares the Skills extension (`io.modelcontextprotocol/skills`). A request that declares the extension isn't a reason to refuse the tool call.